Live preview deltas (`event_delta` events carrying partial assistant text) in Claude Managed Agents go only to the connection that opted in with the `event_deltas[]` query parameter, and only for as long as that connection stays open. The rule is the same for the session-level stream, `GET /v1/sessions/{id}/events/stream`, and for every thread stream, `GET /v1/sessions/{sid}/threads/{tid}/stream`. Timing matters too: a connection opened after a model request has started gets no deltas for the event that request is producing.